**Q: Same TypeScript Agent SDK code, `bypassPermissions` mode. On my laptop the `always_ask` tool hits `canUseTool`, but in a cloud session it just runs. Would `destructiveHint` fix it?**

Annotations won't help here. In `bypassPermissions` mode, the outcome depends on the `CLAUDE_CODE_REMOTE` environment variable. When it is `true`, as it is in a cloud session, a call to an in-process MCP tool marked `permission_policy: "always_ask"` is approved without your callback, whatever annotations the tool carries. Anywhere else, the call reaches `canUseTool`, which explains the laptop result. To get the callback in a cloud session as well, run that session in `default` or `acceptEdits` mode instead. The policy itself needs Agent SDK v0.3.301 or later and Claude Code v2.1.301 or later.